**Q: Two balances in my Claude Console org: credits I bought and credits from my Ultra plan. Which one drains first?**

The included ones. When a Claude Console organization holds both the API credits that come with a Claude Max, Ultra, or Team plan and credits you purchased, the included credits are spent first and the purchased credits after them.

Suppose you have $200 USD from Ultra and $50 USD that you bought. Claude API usage draws down the $200 before it touches the $50. This applies to products that the included credits cover: the Claude API, Claude Managed Agents, the Claude Agent SDK, and the playground. Claude Code isn't covered by them.